Regular expressions are holding together a spreadsheet import validator. Its parallel agents each write a paragraph about problems they found, and the developer scrapes those paragraphs to sort issues by urgency.

Anthropic's orchestration mode example for the Claude API gets structured JSON from subagents through a custom `report_findings` tool. Its description says to call it exactly once, when investigation is done, and the call ends the subtask. Two inputs are required: `summary`, two or three sentences of synthesis, and `findings`, an array of objects. The Python schema for each object, with descriptions omitted, is:

```python
{
    "type": "object",
    "properties": {
        "claim": {"type": "string"},
        "evidence": {"type": "string"},
        "severity": {"type": "string", "enum": ["high", "medium", "low", "info"]},
    },
    "required": ["claim", "evidence", "severity"],
}
```

`claim` states the finding in one sentence, and `evidence` says how it was verified: a file, a line or command output. The validator can then sort on `severity` and drop its scraping code.